**Withholding an answer is a weak brake**

Staying silent on a request may look like a way to stall both that step and everything after it, but it does neither reliably. The agent can accomplish what the unanswered call was meant to do by some other route. And if you allow a newer call, that one can begin even though the older one remains unanswered. Both behaviors belong to pending confirmations in Claude Managed Agents sessions that use async tools, the beta feature in which tool calls are made from the agent's scripts.